The README of the Code Modernization plugin for Claude Code suggests a reviewer for each early artifact. `PREFLIGHT.md`, which holds the five answers, the scope boundary and the build checks, goes to whoever owns the build. `ASSESSMENT.md` and `REPORT.html` go to the engineering lead or sponsor. `topology.json` and `TOPOLOGY.html` go to engineers who know the system. The five answers respond to the questions that the `modernize-preflight` command asks and that only a person can answer.